An IT administrator at a publishing house wants to see, change and clear the rules for how one company add-on gets installed, and to do it from the Rust tool that handles her other admin chores.

The resource for this in the Anthropic Rust SDK is plugin installation settings, at the beta path `client.beta().organization().plugins().installation_settings()`. It has three methods:

- `list(InstallationSettingListParams)` sends `GET /v1/organizations/plugins/{plugin_id}/installation_settings` and returns `Page<BetaPluginInstallationSetting>`.
- `update(InstallationSettingUpdateParams)` sends `POST /v1/organizations/plugins/{plugin_id}/installation_settings/{target}` and returns `BetaPluginInstallationSetting`.
- `remove(InstallationSettingRemoveParams)` sends `DELETE` to that same `{target}` path and returns `BetaDeletedPluginInstallationSetting`.

The clearing method here is named `remove`, not `delete`, even though its HTTP verb is `DELETE`.

```rust
// params: InstallationSettingRemoveParams
client.beta().organization().plugins().installation_settings().remove(params).await
```